Priya is building an internal assistant that scaffolds new projects with the Claude Agent SDK. Partway through a task, Claude sometimes needs a person to weigh in: it may want permission before deleting files, or it may need to know which database the new project should use. Her app has no way to show these moments to the engineer at the keyboard.

The Agent SDK handles this with a `canUseTool` callback passed in the query options. Through it, the application receives both tool approval requests and clarifying questions. The app surfaces each request to the user and returns the decision to the SDK, so Claude can continue with that input. The option is named `canUseTool` in TypeScript. In Python it is `can_use_tool`, set on `ClaudeAgentOptions`. Some calls never reach the callback, because deny rules, the permission mode and allow rules are checked first and may already allow or deny them.